A QA tester at a home-appliance company is drawing up a test matrix for a feature that lets agents browse alongside customers. Some office machines still run Internet Explorer, and she asks whether they belong in the plan.

According to the `zoom-cobrowse-sdk` skill in the partner-built Zoom plugin (anthropics/knowledge-work-plugins), the Zoom Cobrowse SDK supports Chrome 80+, Firefox 78+, Safari 14+ and Edge 80+. Internet Explorer is not supported, so those machines need another browser.

A supported version can still hit limitations from privacy modes and third-party cookie requirements. The skill says reconnection after a refresh can fail in browser privacy mode, in Safari with "Prevent cross-site tracking" enabled, and in Chrome with "Block third-party cookies" enabled. Its fix is to enable third-party cookies in browser settings. Details are in `troubleshooting/browser-compatibility.md`.